# Briefing: role permissions in the Claude Compliance API

**What the endpoint does.** The Claude Compliance API has an endpoint called List Compliance Role Permissions. Given one organization and one role, it lists the permissions which that role grants.

**How it is addressed.** The method is GET and the path is `/v1/compliance/organizations/{org_uuid}/roles/{role_id}/permissions`. Both identifiers are path parameters: the organization's `org_uuid` comes first, and the role's `role_id` comes after `/roles/`.

**What a call carries.** Anthropic's reference illustrates the endpoint with a curl command against `https://api.anthropic.com/v1/compliance/organizations/$ORG_UUID/roles/$ROLE_ID/permissions`. That command sends two headers:

```
anthropic-version: 2026-10-21
Authorization: Bearer $ANTHROPIC_COMPLIANCE_API_KEY
```

**What a permission looks like.** The reference defines an object, `PermissionListResponse`, as a permission granted by a role. In the example response, the permission appears as an entry in an array named `data`:

```json
{
  "action": "claude_code",
  "resource_id": "a1b2c3d4-e5f6-4789-a012-3456789abcde",
  "resource_type": "organization"
}
```

The sample entry carries three fields. It pairs the `action` value `claude_code` with the `resource_type` value `organization`, and it gives an identifier in `resource_id`. These are the values of one documented sample, not a list of every action or resource type.

**Names to remember.** The path parameters are `org_uuid` and `role_id`, the example's key variable is `ANTHROPIC_COMPLIANCE_API_KEY`, and the documented object is `PermissionListResponse`.